# How to Create a Zoom Doc from Meeting Content

These steps follow the zoom-mcp skill in the partner-built Zoom plugin, found in Anthropic's knowledge-work-plugins GitHub repository. The skill works through MCP (Model Context Protocol) tools and describes a flow of two steps: gather the material for the document, then create the document.

**Before starting.** Check the scope, the named permission that the operation needs. The plugin's "Create a Zoom Doc" example lists `docs:write:import` as required for creating a Zoom Doc through the Zoom Docs MCP server.

**Step 1: Gather the content.** When the material comes from a meeting, use the current Zoom MCP retrieval tools first. Call `search_meetings` with a query in `q` and a date range in `from` and `to`, which the example writes in YYYY-MM-DD form.

```text
search_meetings
  q: "Q1 planning"
  from: "2026-03-01"
  to: "2026-03-06"
```

Next, call `get_meeting_assets`. Its `meetingId` parameter accepts either a meeting ID or a UUID.

```text
get_meeting_assets
  meetingId: "MEETING_ID_OR_UUID"
```

**Step 2: Create the document.** Call `create_file_with_content`, supplying a name in `file_name` and the body in `content`. The example's body is Markdown text with a heading and a list item.

```text
create_file_with_content
  file_name: "Q1 Planning — Action Items"
  content: "# Action Items\n\n- Owner: ..."
```

To put the document under a specific folder or parent object, add the optional `parent_id` parameter.